Record handling in Claude for Manufacturing replaces a raw paste with two steps. The skill saves the full record (a handoff to another skill or a store) where its contract says, or to a file next to the run's other outputs, and names the file in the reply. It then shows a short table of the fields a person decides on, under their contract names: the key, the status, and whichever the record has of `fields_missing`, `data_complete`, `decided_by`, `decided_at`, `follows_recommendation`, `actuals_confidence`, `geometry_path`, `reading_basis` and `approval`. The table never exceeds about a dozen rows.